A project coordinator is handing his Windows laptop to a colleague and wants his Microsoft sign-in gone first. In Claude Desktop on 3P he opens the menu on the row of the local Microsoft 365 connector, the built-in server that calls Microsoft Graph from his device, and selects **Disconnect**. That signs him out and deletes the tokens that the connector stored.

His work account still shows on the machine, because he originally signed in through the OS identity broker, the flow with the system account picker. After a brokered sign-in the operating system manages the work or school account, and it remains after **Disconnect**. To end the sign-in, he removes the account in Windows Settings under **Accounts → Access work or school**. A Mac user would remove it in Company Portal, and revoking the user's sessions in Entra also works.